**Successes plus errors don't add up to my request count**

*Hmm. I count `:succeeded` and `:errored` entries from a Claude API Message Batch in Ruby, and some entries are in neither bucket. I thought those were the only two outcomes?*

There are four. A Message Batch result in the Claude Ruby SDK can also have the type `:canceled` or `:expired`, and your counters skip both. An `else` branch catches the pair, and printing `result.type` tells you which one you got:

```ruby
result = entry.result
case result.type
when :succeeded
  puts "[#{entry.custom_id}] #{result.message.stop_reason}"
when :errored
  puts "[#{entry.custom_id}] #{result.error.error.type}"
else # :canceled or :expired
  puts "[#{entry.custom_id}] #{result.type}"
end
```

All four types are Symbols, so keep the colons in any `when` clause you add.